**A customer wants to hold the bucket themselves**

Some customers of an organization on Claude Platform hold their own storage, in Amazon S3 or in Google Cloud Storage. In that arrangement the organization doesn't create the bucket or any key, because both are the customer's to create. Two tasks stay with the organization: registering the bucket, and afterward linking a workspace to the customer. This is the customer-held bucket setup of Enterprise Frontier Safeguards (EFS), and the linked workspace is one with EFS.